**The `git-subdir` source in Claude Code marketplaces**

`git-subdir` is a source type for a plugin entry in a Claude Code `marketplace.json`. It tells Claude Code to fetch a plugin that is a subdirectory of some other repository, such as a monorepo. The `url` field accepts either a git URL or an `owner/repo` GitHub shorthand, and `path` names the plugin's subdirectory. A minimal `source` value looks like this:

```json
{ "source": "git-subdir", "url": "your-org/monorepo", "path": "tools/my-first-plugin" }
```